**Mac updates without an administrator prompt**

Standard users on a Mac could receive Claude Desktop updates without being asked for an administrator after the third-party (3P) change of 2026-11-24. The condition was the installer: Claude had to come from the PKG of v7.37095.0 or of a newer release. An organization that wants no updates sets `disableAutoUpdates`. Deployments that rely on a configuration server need the same key delivered by that server as well.